Mei-Ling maintains a tool that turns museum catalog entries into visitor texts. Its code holds a fixed list of outputs (a child's version, a scholar's version and a wall label) and sends all three requests for every object. A colleague suggests letting a model pick the outputs, and she asks how that differs from what she already has.

What she has is simple parallelization, in which the subtasks are pre-defined. The orchestrator-workers pattern from the Claude Cookbook recipe of December 19, 2024 differs in its flexibility. A central orchestrator LLM reads the specific input and decides at runtime what subtasks to create, then passes them to worker LLMs. This makes it more adaptive than a pre-defined parallel workflow.

In Mei-Ling's tool, the fixed list would disappear, and a bronze axe head and an oil portrait could each get their own set of texts.